**Q: Ops question. How do I configure a Claude Code self-hosted environment, and is there anything I can monitor?**

Configuration is done through CLI flags and environment variables, and for monitoring there are metrics and a health endpoint.

For example, a runner (the program on your hosts that executes cloud sessions) honors proxy variables such as `HTTPS_PROXY` and `NO_PROXY` set in its process environment, and sessions inherit them from it. Runner flags include `--agent-proxy-url`, which can't be combined with `--proxy-authorization-command` or `--proxy-authorization-file`.

The environment itself, the named destination that groups runners, is created in claude.ai admin settings. Self-hosted environments are in public beta on Team and Enterprise plans and are off by default.